Six suspicious spots turned up when a podcast-production startup checked why its episode-planning assistant on Claude Fable 5.2 forgets earlier reasoning, and the notes are a loose pile of screenshots.

The feature at work is preserved thinking: each `thinking` block's `signature` records the system prompt, tools and earlier messages, and the Claude API requires a match when the block is replayed. An audit entry for each history edit holds four things: the cause in the API's words (the `pattern`), the site in the code, the traffic class it is on, and whether it is deliberate or accidental.

That last item decides the fix. An accidental edit is removed outright. A deliberate one is replaced by its append-only form, which adds to the conversation without changing what was sent. Where no such form exists yet, the team measures the edit and then decides.